**`webhook_url` in `inference_hooks_config_updated`**

`webhook_url` is a string on the Claude Compliance API's `inference_hooks_config_updated` activity (`GET /v1/compliance/activities`). It identifies the endpoint that Inference hooks sends prompts, responses and files or their details to after the change, but only by scheme and host, for example `https://hooks.example.com`. The port, path and query are never included. The field is empty when the address cannot be shown safely, and also on activities recorded before it was limited to scheme and host.